**Q: I'm new to the Claude Agent SDK. My agent reorganized the project, made a couple of new folders and moved another one. I rewound to the first checkpoint expecting the old layout back, but the folders didn't change. Did I rewind to the wrong point?**

The checkpoint probably isn't the problem, because file checkpointing deals with file content only. When you call `rewindFiles()` (TypeScript) or `rewind_files()` (Python), Claude Code deletes the tracked files it created and returns the tracked files it modified to their content at that checkpoint. Directory operations are outside that scope: a rewind doesn't undo creating a directory, moving one, or deleting one. Your new folders and the moved folder will stay as they are whichever checkpoint you pick.